**Keeping a whole Managed Agents session in one trace**

Claude SDK calls that have no parent OpenTelemetry span each start their own trace, which is why `agents.create` and `environments.create` show up as two separate traces in the Claude Cookbook example. To collect every request and locally run tool of a Claude Managed Agents session together, open one span of your own first and do the session work inside it. In Python that is `with tracer.start_as_current_span("handle_ticket") as span:`, followed by this line once the session exists:

```python
span.set_attribute("anthropic.session.id", session.id)
```

The attribute name comes from Claude's beta OpenTelemetry tracing and may change between versions.